Priya, who runs a small bike repair stall, wants Claude to model a tray for loose bolts. Before she types her request, a friend warns her that nothing will get made unless one switch in her account is on.

The friend is right. Claude 3D Builds, the beta artifact type for designing physical objects on Pro, Max, and Ultra plans, depends on a capability named Cloud code execution and file creation. Claude needs it in order to make a design. Priya turns it on by going to Settings > Capabilities. If she can't find that label, she is probably seeing the updated Settings layout, where the same capability is called Create and edit files. With it enabled, she can ask Claude to use 3D Builds for her tray.